**No more MCP tunnels can be created**

Permanent archiving is what happens to an MCP tunnel that you remove in Claude Enterprise, so pick an unused one and coordinate with the operator of its tunnel stack. If every tunnel is needed, raise the limit question with your Anthropic account team instead. An Owner faces this decision when claude.ai displays "This organization already has the maximum number of tunnels it may create" or "Limit of 10 tunnels reached".